On Monday morning, a site reliability engineer named Jorge sees dozens of alerts saying that stored secrets for Claude Code were deleted. His teammate insists that she removed only one outdated access policy on Friday.

One action can account for all of it. The policy was a Claude Code agent proxy profile, a reusable bundle of access policy, and the secrets were its credentials, which the agent proxy injects into requests that Claude Code sessions send to approved external services. Deleting a profile removes its policy from everything it was bound to and also deletes the credentials attached to it.

The Compliance API feed (GET `/v1/compliance/activities`) shows one `ccr_agent_proxy_profile_deleted` activity for the profile. Each deleted credential additionally emits its own `ccr_agent_proxy_credential_deleted` activity, at most 100 per profile deletion. Jorge matches `profile_id` across the two types, keeping in mind that a profile with more than 100 credentials will not show them all.